`ClaudeAgentOptions(...)` is the Claude Agent SDK's Python configuration object (`options` in TypeScript), and you construct it for each run. In Claude Managed Agents (beta), its counterpart is one call that creates an agent, which the server then persists and versions. The HTTP endpoint is `POST /v1/agents`, the CLI command is `ant beta:agents create`, and the Python SDK call looks like this:

```python
from anthropic import Anthropic

client = Anthropic()

agent = client.beta.agents.create(
    name="Task Runner",
    model="claude-opus-5-6",
    tools=[{"type": "agent_toolset_20260401"}],
)
```